In the billing system of a regional telecom wholesaler, a business that buys Claude API access appears as a company name and an account number. The engineer wiring up onboarding wonders where each value belongs when registering the buyer with Anthropic.

The Claude API's user profiles, which identify end customers, have a place for both. In the Python SDK:

```python
profile = client.user_profiles.create(
    name="Example Corp",
    access_type="passthrough",
    external_user_details={"reference_id": "cust-123"},
)
```

The company's name goes in `name`. The account number goes in `reference_id`, nested inside `external_user_details`. `access_type="passthrough"` marks a customer that buys API access from you, while a customer that merely uses your product leaves the field out and gets the default, `application`. One company gets one profile, however many employees it has. The engineer saves the returned `uprof_` ID because the call isn't idempotent, then passes it as `user_profile_id` on that company's requests.